**Q: We use bedrock-runtime. Is Claude Messages API support there a step behind regular Amazon Bedrock?**

No. Amazon Bedrock (bedrock-runtime) and Amazon Bedrock are named as two separate platforms, but the Messages API has an identical support status on both: "Available", for "All models". The bedrock-runtime entry carries no lower status and no shorter model list in the Messages API's support listing. Both fall under the single support row that also covers the Claude API, Claude Platform on AWS, the Anthropic managed and Google managed versions of Claude Models on Google Cloud, and Microsoft Foundry.